**What's the practical difference between `block` and `continue` for a failing hook in Code Mode?**

Both are values of `onFailure` on a `command` or `http` `PreToolUse` hook. These outcomes hold on Claude Code v2.1.329 or later for tool calls made from code in Code Mode, the experimental feature in which Claude writes JavaScript that makes the calls.

With `"onFailure": "block"`, the call is refused if the hook times out, and it is also refused if the hook fails another way, such as a missing script. With `"onFailure": "continue"`, the call goes on to permission checks in both cases. Each value therefore treats the two kinds of failure alike. Leaving `onFailure` unset splits them: a timeout refuses the call, while other failures go on to permission checks, with rare exceptions.